The beta header `model-context-window-exceeded-2025-08-26` changes how the Claude API treats overflow on models earlier than Claude 4.5. Without it, those models return a validation error when input tokens plus `max_tokens` exceed the context window size. With it, they opt in to the behavior of Claude 4.5 models and newer: the request is accepted, and generation that reaches the limit stops with `stop_reason: "model_context_window_exceeded"`. Input that is too large by itself still gets a 400 `invalid_request_error` on every model.